Reconciling the month's spend for a grant-proposal drafting tool, a developer finds that the internal meter reads lower than the Claude API bill. The meter skips every streamed draft that was halted, on the theory that discarded text is free.

A draft stopped partway is a streaming refusal: a safety classifier ended the response with `stop_reason` `"refusal"`. The request is still billed for its input and for the output generated up to that point, although the app throws the partial text away.

The meter should record these requests too. The `message_delta` event that carries the refusal also reports `usage`, for example `{"output_tokens":18}`. This rule covers refusals that arrive partway through a stream. A refusal before any output is a separate case, covered under refusals and fallback pricing.